Writing a test plan, QA engineer Yuto needs to predict which links in his company's MCP App will open at once inside Claude and which will ask for confirmation. The connector's Connectors Directory listing has this in **Allowed link URIs**, the field naming destinations that skip the modal:

```text
https://example.com
https://docs.example.com
example-app
```

For `ui/open-link` requests sent after a click, three of his test links open immediately: `https://example.com/pricing`, `https://docs.example.com/getting-started?ref=claude`, and `example-app://open/project/123`, the last one except in Claude Desktop, which doesn't open custom-scheme links.

Three others still bring up the **Open external link** modal. `https://blog.example.com` does because that subdomain isn't listed. `http://example.com` does because it isn't HTTPS. `https://example.com.attacker.net` does because its hostname is different, even though it begins with the same text.